# Following SCIM provisioning in the Compliance API activity feed

Provisioning, updating and deleting a user through a SCIM directory each leave their own kind of record in the feed at `GET /v1/compliance/activities`. Provisioning shows up as `scim_user_created`, an update as `scim_user_updated`, and a deletion as `scim_user_deleted`. Every one of them must carry a `user_id` string. One request can ask for all three by repeating the type filter:

```
GET /v1/compliance/activities?activity_types[]=scim_user_created&activity_types[]=scim_user_updated&activity_types[]=scim_user_deleted
```